A science lesson plan ending in "Generated without the Learning Commons Knowledge Graph. Standards and OpenSciEd alignment reflect general best practice." carries the footer required when the graph was not connected and the draft came from best knowledge. The English Language Arts version shares the first sentence and differs in the second: "Standards and misconceptions reflect general best practice." Both footers are specified for Claude by the `k12-lesson-plan-creation` skill in Anthropic's k12-teacher-skills repository.